**Q: What will /claim-chart want to know before it starts a civil element chart?**

Step 1 of civil mode in the `/claim-chart` skill, part of Anthropic's claude-for-legal repository, tells Claude to pin down four things. First comes the cause of action or defense, and multiple counts are charted separately. Second is the side. Third is the jurisdiction, meaning both the state and the court. Fourth is the pleading: the skill has Claude load the complaint, counterclaim or answer. The pleading is loaded so that the chart tracks the counts actually pleaded rather than a generic version of them.